# Connectors, plugins and skills in Claude's legal tools

Anthropic's article "Claude for the legal industry" rests on three building blocks. An MCP connector brings legal work into Claude: the documents, communications and records tied to specific matters. A practice-area plugin packages tasks lawyers run most often. Customization is the third block, since connectors and plugins are both built on open protocols and firms or in-house teams can adapt Claude to how they practice.

Some connectors lead to other legal AI systems. Harvey brings its legal intelligence into Claude for general legal inquiries, analysis over Vault projects and research questions for select knowledge sources. Solve Intelligence serves prior-art search, claim mapping and patent drafting by connecting Claude to patent and non-patent literature, legal texts, SEP technical standards and the open web. Thomson Reuters connects Claude to CoCounsel Legal, which the article characterizes as fiduciary-grade, covering end-to-end drafting, research, review and validation across all major practice areas. Its grounding is Westlaw primary law, Practical Law guidance, KeyCite and the user's own documents, and the article calls its outputs transparent and verifiable.

Claude skills are reusable instructions that encode a team's playbooks and standards. In Microsoft Word they draft, redline and compare clause by clause against those playbooks, tracking each change and explaining why it was made. Rote work falls to them as well: pulling fallback language from approved playbooks, removing internal comments before a draft reaches the counterparty, and giving an execution copy its final formatting check.

The same article addressed access to legal help. Anthropic said it was partnering with the Free Law Project, the Justice Technology Association and others working to put legal help within reach of people who can't currently access it.